The founder of a travel-booking service has both a plugin and an MCP connector in Anthropic's directory. She wants to know which skills people actually run, whether errors are common, and which server tools get called. Her current method is asking customers on calls.

The developer portal at claude.ai/directory/manage has figures for both listings. A published plugin's **Usage** tab shows installs, versions, how often each skill and MCP server runs, and error rates. A listed connector has its own dashboard, which shows server health and usage by tool. For the question about skills and errors she opens the plugin's **Usage** tab. For the per-tool question she needs the connector's dashboard, because the **Usage** tab doesn't break usage out by tool.